Version pinning for custom Agent Skills, meaning an exact version ID in the Claude Messages API `container` parameter, helps prompt caching as well as stability. With `"version": "latest"`, publishing a new version of the Skill can invalidate the cached prefix if that version changes the Skill's description. A pinned request keeps using the version it names when newer ones are published.